The structured outputs beta opened on November 14, 2025 for two models, Claude Sonnet 4.5 and Claude Opus 4.1. Developers enabled it with the beta header `structured-outputs-2025-11-13`. It provided guaranteed schema conformance for Claude's responses in two forms: JSON outputs, for structured data responses, and strict tool use, for validated tool inputs. On January 29, 2026, structured outputs left beta on the Claude API for Claude Sonnet 4.5, Claude Opus 4.5, and Claude Haiku 4.5, while remaining in beta on Amazon Bedrock and Microsoft Foundry.